Roles, the credential store, Delta Sharing and audit logs are the four governance areas of Oracle AI Data Platform (AIDP) that one Claude Code plugin lists as within its reach. The listing puts it as "Governs the platform (roles, credential store, Delta Sharing, audit logs)". It is Oracle's 37-skill Oracle AI Data Platform Workbench Engineer Agent.